# Design note: allowed hosts aren't an account boundary in Claude Tag

**Context.** Claude Tag's federated agent access connects Claude in Slack channels to AWS roles and Google Cloud identities. Each connection has a list of allowed hosts. A host such as `s3.us-east-1.amazonaws.com` or `storage.googleapis.com` serves every customer of that cloud. The list therefore limits which services Claude calls, and it doesn't limit which accounts or projects Claude reaches.

**How Claude can reach outside the organization**

| Connection | Claude reaches an outside resource when |
| :- | :- |
| AWS role | The role's permissions policy and the resource's policy in the other AWS account both allow it |
| Google Cloud identity | A project grants the identity access, including a project outside the organization |

**Decisions**

1. For AWS, the role's policy names the organization's own resources or carries an `aws:ResourceOrgID` condition. For S3, the connection can also allow only the bucket's own host, such as `example-reports.s3.us-west-2.amazonaws.com`.
2. For Google Cloud, a Principal Access Boundary policy is bound to limit the identity's reach. It does so for the permissions Google lists. The connection allows only the hosts of the services Claude needs.
3. Provider-wide wildcards are replaced. `*.amazonaws.com` and `*.googleapis.com` allow every host under their domain, including hosts that the channel's environment doesn't allow.

**Verification.** An admin reads the **Allowed hosts** column of the **Cloud roles** table for each connection and replaces any provider-wide wildcard in that connection's **Edit connection** dialog.